# Design note: a local mirror of a memory store on Amazon Bedrock

**Goal.** Keep a local copy of the memories in one memory store, using the Managed Agents beta API on Amazon Bedrock, and download text only when it has changed. A memory is a text document at a path inside the store.

**What to record.** The 200 response of the Update a Memory endpoint has ten fields:

| Purpose | Fields |
|---|---|
| Identity | `id`, `memory_store_id`, `memory_version_id`, `type` (`"memory"`) |
| Location | `path` |
| Time | `created_at`, `updated_at` |
| Text | `content`, `content_size_bytes`, `content_sha256` |

The mirror saves `memory_store_id` and `id` on every row, because the update URL needs both. Its path parameters are `memory_store_id`, the `memstore_...` ID of the store holding the memory, and `memory_id`, the `mem_...` ID of the memory being updated.

**Detecting change.** Every `BetaManagedAgentsMemory` object has `content_size_bytes` and `content_sha256` set. The mirror compares both with its saved values and needs no text to do so.

**Controlling payloads.** The optional `view` query parameter determines whether a returned `memory` or `memory_version` includes `content`. List, create and update operations default to `basic`, and retrieve operations default to `full`. These defaults suit the mirror: it lists the store without text, then retrieves only the memories whose values differ.

**Alternative considered.** Listing with `view=full` would deliver the text in the same pass. It was rejected for routine syncs because it transfers unchanged content and returns at most 20 items per page. It remains an option for the first load, when every memory is new to the mirror.